**Claude caps requests at 20 tools, right?**

*A coworker told me that, so I've been holding back on adding a calculator and a date helper to our Claude Sonnet 5 agent. We have 20 strict tools already.*

Your coworker remembered the number but not its scope. On Claude 5.5 and earlier models, Sonnet 5 among them, the structured outputs limit of 20 covers strict tools: those defined with `strict: true`, which turns on strict tool use and its schema grammar. Tools without that flag aren't counted toward the 20, even in the same request.

So your agent is at the strict ceiling, and the two helpers can join as non-strict tools without crossing it. To make either one strict, another tool would have to drop `strict: true` or leave the request.